A backend developer at an online bookshop has a pull request ready late on a Friday. The tests passed, but she remembers recent trouble with the checkout service and wants a reasoned opinion before shipping.

The Rootly plugin for Claude has a skill for this moment, called deploy-check. It is meant for use before deploying, for example, a branch or PR. The skill assesses the proposed deploy using four kinds of input: the diff, review and test evidence, rollout safeguards, and Rootly incident context. That last input is what speaks to her worry, because the assessment draws on incidents as well as on the code change itself. The result is a recommendation of GO, CAUTION, or NO-GO, given with reasons. She can read those reasons and weigh them before deciding whether to release.